An executive assistant keeps a wish list for the office developer: flag anything urgent from the boss, clear newsletters out of the inbox, send a summary once a day, and treat certain senders differently depending on several conditions. The developer wonders whether these need separate tools.

In the email-agent demo from Anthropic's claude-agent-sdk-demos repository, all of them fall under listeners, which are event-driven TypeScript scripts that run custom logic when an event occurs. Listeners are meant for five kinds of work:

- proactively monitoring important emails, such as urgent messages from a boss
- responding to events automatically, for example archiving newsletters or sending notifications
- building custom workflows triggered by email patterns
- running scheduled, time-based actions such as daily summaries
- applying complex conditional logic to email handling

The developer can write one listener per wish, using the `email_received` event for incoming mail and `scheduled_time` for the daily summary.